`1/sqrt(n·R)` is the rough formula for the noise floor of an eval scored as a pass rate, with n as the number of cases and R as the number of reps per case. The noise floor is the half-width of the paired-difference 95% confidence interval on the target metric. When testing a Claude API prompt on 25 cases × 2 reps, the formula yields about ±14 points; 100 cases × 2 reps yields about ±7. It is an approximation, and it is stated for pass-rate metrics.